**Q: Half our company lives in Slack and Google Workspace, the other half in Microsoft 365. Does Claude have to search those one at a time?**

It doesn't have to. Claude's Microsoft 365 connector can be used with enterprise search. When enterprise search is enabled, it can query Microsoft 365 alongside your other connected services, giving unified search across Slack, Google Workspace, Microsoft 365, and more.

The Microsoft 365 side needs its usual setup: a Microsoft Entra Global Administrator grants consent for the tenant, and on Team and Enterprise plans an organization owner enables the connector. Claude mirrors each member's existing Microsoft 365 permissions, so members can't reach Microsoft 365 content through Claude that they couldn't already see directly.